**I'm curious about the backstory. Why did Anthropic bother building its own AI reviewer for pull requests?**

Anthropic gave its reasons in the March 9, 2026 announcement of Code Review for Claude Code. Code output per Anthropic engineer had grown 200% in the previous year, the company said, and reviewing all that code had become a bottleneck. It reported hearing the same from customers every week: developers were stretched thin, and many pull requests (PRs) got skims where they needed deep reads. In Anthropic's words, "We needed a reviewer we could trust on every PR." Code Review, a multi-agent system for deep reviews, is what it built in response.